Owen administers Slack for a game studio and wants the brainstorming channels to stay human-only. So far he has pinned a note in each one asking people not to invite Claude.

Claude Tag, Claude working in Slack channels, can be blocked before anyone invites it. A Blocked channel pattern, in the Advanced settings, keeps it out of matching channels even if someone invites it, which suits a group of channels like Owen's. For a single channel, that channel's own `Enable Claude Tag in this channel` switch does the same job.

Confining Claude Tag to chosen channels is a separate goal from blocking certain ones. On a Team plan, blocked channel patterns are the fence for that goal too, so a Team-plan studio like Owen's uses patterns in both cases.